The Claude for Legal QUICKSTART.md, in Anthropic's anthropics/claude-for-legal repository, states: "Every output is a draft for attorney review." It describes three behaviors of the plugins: they flag what they are unsure about, mark citations by source, and gate anything irreversible. A lawyer still reviews the output, verifies it and takes responsibility for it. Of that review, the guide says that the plugins make it faster and do not replace it.